**My code crashed because a tunnel's `display_name` was null. Is that a bug? What are the limits on that field?**

That is expected behavior. In the `BetaOrganizationTunnel` object, which the Claude Admin API's deprecated beta Archive Tunnel endpoint returns for an MCP tunnel, `display_name` is typed as a string or `null`. When present, it is a human-readable name between 1 and 255 characters long, such as `"Production"`.

You get `null` in two situations: the name is unset, or it is withheld. A `null` therefore doesn't prove that the tunnel has no name. Have your code handle the missing value, for instance by showing the tunnel's `id` in its place, since `id` is always a string.